**Knowing which branch and commit were validated**

After validating plugin marketplace content with the Plugins API, a Claude Enterprise administrator may want to tie the report to an exact revision. The validated commit is reported in `commit_sha`, with a caveat for uploaded archives: when the ZIP came from a Git host, the value is copied unverified from the file's comment field, if the host wrote one there. A branch name is not always reported. Archives, requests made by commit SHA, and requests that named no branch and read the default one all produce `null` in the branch field, `ref`.